# Decision guide: matching a security question to a Claude Enterprise feature

The Claude Enterprise plan adds several security features on top of the Team plan, and each answers a different question. The table pairs common questions with the feature that fits.

| Question | Enterprise feature |
| --- | --- |
| Is there a record of what happened? | Audit logs |
| Can a program retrieve chats and files? | Compliance API |
| Who controls the encryption key? | Customer-managed encryption keys |
| Where does inference run? | US-only inference |
| Is there support for identity management? | System for Cross-domain Identity Management (SCIM) |
| Can data retention be customized? | Custom data retention controls |

**Audit logs or the Compliance API.** Audit logs capture key information about user actions, system events, and data access. The Compliance API is the choice when software needs to fetch Claude usage data. That data covers activity logs, chat histories, and file content, and results can be filtered by user and by time range.

**Encryption keys or US-only inference.** These two features address separate matters. With customer-managed encryption keys, the organization provisions a key in its own cloud provider and keeps control of it, and Anthropic uses that key to protect the team's chats, projects, and files in Claude. US-only inference is about location: it keeps the organization's inference, meaning the model processing that produces Claude's responses, within the United States. A question about key ownership points to the first feature, and a question about where inference takes place points to the second.